**We're about to turn on Slides and Docs in Claude for our team. How many artifact credits do I need to allocate per person beforehand?**

None, because artifacts have no separate allowance to provision. On Claude Team and Enterprise plans, artifacts, including designs, decks, and docs, count toward each user's existing usage limits. Those limits are shared with the rest of Claude, including Claude Code, so a user who builds a deck draws on the same limits as when they chat or code. How the usage is charged depends on the plan: Team and seat-based Enterprise plans draw from each user's seat limits, while usage-based Enterprise plans bill at standard API rates.